A utilization review nurse at a health plan has a request listing three procedure codes and wants to know whether each is still in use. The Prior Authorization Review skill, a Claude Code skill in the anthropics/healthcare repository, covers this in Step 2b of its Intake & Assessment subskill. Claude is told to check every CPT/HCPCS procedure code with WebFetch against the CMS Physician Fee Schedule:

```python
for code in cpt_hcpcs_codes:
    result = WebFetch(
        url=f"https://www.cms.gov/medicare/physician-fee-schedule/search?Y=0&T=4&P=0&L={code}",
        prompt="Extract the following information: 1) Is this CPT/HCPCS code valid and currently active? 2) Short description of the procedure/service 3) Status (active/inactive/deprecated)"
    )
```

For each code, Claude stores three values for the assessment: whether it is valid, a short description of the procedure or service, and its status of active, inactive or deprecated. It then displays a brief summary of the validated codes with their descriptions and status.